The parenthetical that follows "Claude Models on Google Cloud" names the operator of the service. "(Anthropic managed)" means that Anthropic operates the Claude API you call. "(Google managed)" means that Google operates the Claude models, as part of Google Cloud's Agent Platform. Neither label changes the starting point: in both cases you use Claude through your own Google Cloud project.